LetsBot is a platform for managing WhatsApp Business activity. In the Claude marketplace it appears as a connector, an integration that a user adds to Claude so that Claude can work with an outside service. The listing carries the tagline "Manage your Letsbot conversations and get smart reports," and it offers an "Add to Claude" link for setting the connector up.